**"The block is bound to a different conversation" after compaction on the Claude API**

*Our agent uses async tool calls and compaction at a token threshold. When a slow tool finishes, we overwrite its earlier result in the history. Afterward we get `The block is bound to a different conversation`. Is that related?*

It can be. One known trigger for this thinking block error is an async tool call that was still running while compaction at a token threshold took place, and that you edited or removed afterward. Overwriting the result fits that pattern.

Keep the call and its latest result untouched in `messages`, which is spelled `Messages` in the C# and Go SDKs. When newer results arrive, send them in new blocks instead of changing what is already in the history.